The Plugins API for Claude Enterprise organizes 18 endpoints under two base paths. Four of its five resources use `/v1/organizations/plugins`: plugins (five endpoints), plugin versions (four), installation settings (three) and shares (one). The remaining resource, plugin marketplaces, has five endpoints under `/v1/organizations/plugin_marketplaces`. Versions, installation settings and shares are nested beneath a specific plugin, for example `/v1/organizations/plugins/{plugin_id}/versions`.